A behavior change in the Anthropic SDK for Java needs a test that fails without the change and passes with it, and the change must stop applying when the PR's feature is turned off. A bug fix to duplicated logic cannot touch just one of the copies. Missing any of these draws an Important report under the review instructions in the repository's REVIEW.md.